**What belongs in a spec's list of unanswered questions? Everything anyone might ask?**

Only questions that really lack an answer. The write-spec skill in Anthropic's product-management plugin says that open questions "should be genuinely open", and that questions which can be answered from context should be left out. If the information already at hand settles a point, it doesn't go on the list.

What remains are questions that need answers before or during implementation. The skill says to tag each one with who should answer it (engineering, design, legal, data or stakeholder) and to distinguish blocking questions, which must be answered before starting, from non-blocking ones.